During a vendor review, a procurement lead asks why the supplier picked one AI model over the others and whether any comparison was run. For Netomi, CEO Puneet Mehta has given an answer. Cortex, the interface in Netomi's ADX Studio where teams describe business objectives and have them reasoned through against a brand's products, policies and competing priorities, takes sophisticated reasoning, and he said that is why Netomi chose Claude. According to Mehta, Netomi evaluated five frontier models in Cortex, and Claude Fable 5.2 came out ahead on the measures the company cares about most. He named four of them: reliability, accuracy, safety and quality. The result is Netomi's own evaluation, carried out in its own product.